When a user of a meeting-notes product disconnects a third-party tool, a background job should retire the stored login that the agent used for it. The developer granted the job `ArchiveVault` and `DeleteVault`, and the calls were still refused.

Those two AWS IAM actions apply to a whole vault, the container for credentials on Claude Platform on AWS. Writes to a single credential all map to `aws-external-anthropic:UpdateVault`:

| Operation | Route |
| --- | --- |
| Create | `POST /v1/vaults/{id}/credentials` |
| Update | `POST /v1/vaults/{id}/credentials/{id}` |
| Archive | `POST /v1/vaults/{id}/credentials/{id}/archive` |
| Delete | `DELETE /v1/vaults/{id}/credentials/{id}` |

The job needs `UpdateVault`. For roles that should be restricted, the consequence runs the other way: a deny on `aws-external-anthropic:Create*`, `Delete*` or `Archive*` leaves credential creation, deletion and archiving allowed.